Which values should a Terraform configuration expose so that code can start a Managed Agents session? At minimum, it must say which agent runs and in which environment, so output the agent's `id` and the `environment_id`. If the session should also name a specific agent version, vaults or memory stores to mount, add outputs for `version`, `vault_ids` and `resources`. Outputs are the handoff because the Anthropic Terraform provider doesn't manage sessions as resources.